Lena writes C++ for a sports analytics startup. Her Windows app already enters the coaches' meetings, and she now wants a safe order of calls for switching on frame capture.

The Zoom plugin for Claude gives a pattern for the Windows Meeting SDK, placed in an `OnInMeeting()` function. It gets the recording controller, checks that recording can start, starts raw recording, and waits 500 milliseconds for recording to initialize. This version omits the logging:

```cpp
IMeetingRecordingController* recordingCtrl =
    meetingService->GetMeetingRecordingController();
if (!recordingCtrl) {
    return;
}

SDKError canStart = recordingCtrl->CanStartRecording(false, 0);
if (canStart != SDKERR_SUCCESS) {
    return;
}

SDKError err = recordingCtrl->StartRawRecording();
if (err != SDKERR_SUCCESS) {
    return;
}

std::this_thread::sleep_for(std::chrono::milliseconds(500));
```

Each check returns early on failure, so Lena's app reaches the pause only when the controller exists and both calls returned `SDKERR_SUCCESS`.